Tomás, a student learning web development, uses a terminal with a pale background. Some of the text that Claude Code shows is hard for him to read against it, and he has been squinting through sessions.

Claude Code has its own themes, and he can pick one that suits his terminal. Typing `/theme` lets him choose one directly, and the theme picker inside `/config` offers the same choice. A preset such as `light` is among the built-in options.

Tomás should know where the boundary lies. The theme that he selects is a Claude Code theme, and Claude Code has no control over the terminal's own color scheme. The terminal application sets that scheme, so if he wants the terminal itself to look different, the change belongs in the terminal application rather than in `/theme`.